Someone at a studio that sells a game-dialogue tool tidied up old workspaces in the Claude Console. Since then, customers approve paying for their Claude usage, but the server's token step fails every time.

When the code exchange in Claude Platform OAuth linked billing (beta) returns `unauthorized_client`, check three parts of the app's setup in the Console:

1. **Operator service account.** The app needs one. Without it, `error_description` reads `the client is not registered for this grant`.
2. **Default workspace.** The app needs one that isn't archived.
3. **Membership.** The operator service account must be a member of that workspace. Choose a workspace that it belongs to, such as the built-in workspace named **Default**.

For the two workspace checks, `error_description` names the problem. An archived default workspace would explain this studio's failures. After the fix, exchange the same code again, within the 5 minutes that it lasts.